`email_hash` and `name_hash` are optional fields of `external_user_details` on a Claude API user profile (beta, created with `POST /v1/user_profiles`). The first is a hash of the entity's email address and the second is a hash of the entity's name. The platform computes both, and each must be 1 to 255 characters long. Anthropic treats the values as opaque strings and does not prescribe which hash function produces them.

```json
{
  "external_user_details": {
    "email_hash": "<hash computed by the platform>",
    "name_hash": "<hash computed by the platform>"
  }
}
```